A project may have Claude-specific instructions in `CLAUDE.md` and shared ones in `AGENTS.md`, and need Claude Code to see both. Duplication isn't a risk in this mode: when a `CLAUDE.md` already brings in `AGENTS.md` by import or by symlink, Claude Code notices that the file is loaded and doesn't read it again. In each directory, `AGENTS.md` is placed after the `CLAUDE.md` files. To get this behavior on v2.1.277 or later, run `/config` and set **Project instructions** to `claude-md-and-agents-md`.